**Q: I'm new to evals. If I write a prompt fix for three failing cases and those three now pass, why would I need to rerun everything else?**

A narrow fix can damage cases it wasn't aimed at. Anthropic saw this in its first search on tau2-bench retail with the Claude API skill's `hillclimb` command, which tests each configuration change on the full evaluation set. With Claude Sonnet 5 at `low` effort, the search tried an edit telling the agent to transfer to a human only when asked. The edit fixed the 3 cases it targeted, but it broke 10 others with a generic "say what you can and can't do" template. It scored 71.9%, and the search rejected and reverted it.